**So our company just moved all its messaging to Microsoft Teams, and I'm setting up the productivity plugin this week. I assumed Teams comes included for chat. Does it?**

It doesn't come included. For the chat category, which the plugin's files write as the placeholder `~~chat`, the productivity plugin in anthropics/knowledge-work-plugins includes a Slack server. Microsoft Teams appears in the plugin's CONNECTORS.md under other options, along with Discord. Teams is still a valid choice: the plugin's `.mcp.json` pre-configures certain servers, yet any MCP server in the chat category works. The difference is that Slack is the included one, while Teams and Discord are listed alternatives.